**Comparison: an out-of-scope lead and a held message**

The speed-to-lead skill in Anthropic's Small Business plugin treats these two kinds of inbound message differently.

| | Out-of-scope lead | Held message |
|---|---|---|
| Does it get a draft? | Yes | No |
| Digest section | ✎ drafted, waiting for your approval | ⚑ held, no draft |
| What the owner does | Approves the draft | Verifies by a channel on file |
| Made-up example | Priya, whose commercial kitchen refrigeration work is referred to Basin Cooling | "Terrance Bell", asking for a deposit to a new account |

An out-of-scope lead asks for work the business does not do. The skill's shared rule, to answer the actual question first and so prove a real person read the message, still holds, and the answer is an honest no plus a referral. The skill argues that a referral comes back in a small market, while saying nothing invites a review complaining that nobody answered. With no one to refer to, a short decline still beats silence.

A held message gets no reply draft at all. In the worked example, the request to pay a deposit to a new account comes from a sending domain that is one letter off, and the digest tells the owner to verify it by the phone number on file.

On a scheduled run the out-of-scope draft waits with the other drafts. The owner approves a batch by saying "send the qualified ones" or "send all." In the example digest, the first phrase sends only the first three drafts, which propose meeting times, and Priya's referral is fifth in the list. The digest describes nothing as answered or booked until the owner has approved it.